**Questions and answers: cache read prices in the current Claude lineup**

*Is a prompt caching read the same fraction of the input price on every Claude model?*
No. The fraction depends on the model. Four models charge 2.5% of their base input price: Claude Fable 5.2, Claude Fable 5.1, Claude Mythos 5.2, and Claude Mythos 5.1. Another four charge 5%: Claude Opus 5.6, Claude Opus 5.5, Claude Sonnet 5.6, and Claude Sonnet 5.5. Other models, such as the legacy Claude Opus 4.6, charge 10%.

*What does that come to in dollars per million tokens?*
Claude Fable 5.2 lists $8 for input and $40 for output, so a cache read is $0.20. Claude Opus 5.6, at $4 input and $20 output, also works out to $0.20. Claude Sonnet 5.6, at $2 input and $10 output, comes to $0.10. Claude Opus 4.6 charges $0.50.

*Can a model with a higher input price have cheaper cache reads?*
It can. Input on Claude Fable 5.2 costs $8 against $5 on Claude Opus 4.6, yet its cache reads cost $0.20 against $0.50.

*Which current model has the lowest base price?*
Claude Haiku 5.5 does, starting from $0.10 for input and $0.50 for output per million tokens.

*What else distinguishes the current models?*
Claude Fable 5.2 and Claude Haiku 5.5 have a June 2026 reliable knowledge cutoff, while Claude Opus 5.6 and Claude Sonnet 5.6 reach October 2026. Adaptive thinking, in which the model decides how much to think, is always on for Claude Fable 5.2, Claude Opus 5.6, and Claude Sonnet 5.6, and is supported on Claude Haiku 5.5. All four offer 1M tokens of context and 128K of synchronous output.